**How long can plugin labels and descriptions be?**

Five hundred characters is the most that a plugin's `description` can hold, and 64 characters is the ceiling for `displayName` as well as for `name`, which every plugin must declare. All three are set in a single file that a Claude Enterprise organization includes whenever it uploads a plugin or version through the Plugins API. That file is the manifest, `.claude-plugin/plugin.json`; an upload with no manifest at that path, or with more than one manifest, breaks the upload requirements.